Every month, Grace's logistics firm needs a spreadsheet of deliveries and a PDF summary. Staff currently assemble both by hand. As the backend developer, she wants the server to produce them without anyone opening an editor.

ONLYOFFICE Docs has a Document Builder API for this. It generates documents, spreadsheets, presentations or PDFs server side. The caller sends a POST request containing the URL of a `.js` builder script. The request passes the script's address, so Grace's script has to be available at a URL.

Guidance for calling this API comes from the `web-builder` skill, one of the skills in the ONLYOFFICE Developer Tools plugin in the Claude marketplace. The skill covers v8.2.0 and later. Both of Grace's outputs, the spreadsheet and the PDF, are among the file types it names.